A team may want a Zoom Video SDK session built around a Unity scene, with interaction elements that carry its brand, custom overlays, and runtime controls for participants. The partner-built Zoom plugin for Claude, kept in the anthropics/knowledge-work-plugins GitHub repository, has a name for that combination. Its video-sdk skill calls the scenario "Interactive virtual events" and puts it at the top of its Unity list.